**When a Bundle update doesn't refresh repository names**

Resending an unchanged list leaves a Claude Tag Bundle's recorded repository names as they were. So does a removal-only request in two situations: the organization keeps its data outside the US, or it uses a customer-managed encryption key (CMEK), might use one, or couldn't be checked for one. This matters because the recorded value influences whether the beta Claude Tag API, open to Claude Enterprise organizations only, accepts a repository's former name. The value is the stored name, which dates from the last change to the repository's list.